Marisol, a legal operations manager, supports two lawyers who use the corporate-legal plugin from Anthropic's claude-for-legal repository. One of them is asked which matter a contracts schedule is for, while the other never sees that question. She wants to know why.

The difference comes from a setting. The material-contract-schedule skill tells Claude to check `## Matter workspaces` in the practice-level CLAUDE.md. If `Enabled` is `✗`, the default for in-house users, the skill uses practice-level context and the matter machinery stays invisible. If it is enabled and no matter is active, Claude is told to ask which matter the work is for and to offer two answers. The user can run:

```
/corporate-legal:matter-workspace switch <slug>
```

Alternatively, the user can say `practice-level`.